**Why usage can shift although the tokenizer hasn't changed**

A request moved from Claude Haiku 5.5, Claude Sonnet 5 or Claude Sonnet 5.5 to Claude Sonnet 5.6 may report different token usage for identical content. Tokenization isn't the reason, since all four models share one tokenizer. The difference comes from the tokens that the Messages API adds for tools and for the system prompt, a number that can change with the move. Run a handful of complete requests on both models and check the usage side by side.